An interactive fiction app condenses each story as it grows. Now and then the condensing call succeeds at the HTTP level but holds no text, and the developer's code halts the reader's session with an error screen.

Halting is not needed. On-demand compaction on the Claude API (beta header `compact-2026-09-04`) asks Claude for a summary block to replace earlier messages, and it can come back as a 200 with empty `content`. For two values of `stop_reason`, the right response is to continue without a summary.

`"refusal"` means the request was declined. The summarization call faces the same safeguards as other requests, and `stop_details` identifies the policy category behind the refusal. `"end_turn"` means the call returned no text.

In both cases he leaves the message history untouched, sends the reader's next turn as usual, and can request compaction again later.